**Questions and answers: breach notification in Anthropic's compliance-check skill**

*How fast should a processor report a breach to the controller?*
The checklist for Data Processing Agreements (DPAs) in the compliance-check skill, part of the legal plugin in Anthropic's knowledge-work-plugins repository, says without undue delay and ideally within 24-48 hours. The timing must enable the controller to meet the 72-hour regulatory deadline.

*What if the DPA allows more than 72 hours?*
The skill flags that as a common issue because it may prevent timely regulatory notification. Its standard position is to require notice within 24-48 hours.

*Does the processor owe anything beyond the notice?*
Yes. The checklist verifies that it will assist the controller with security obligations, breach notification, data protection impact assessments (DPIAs), prior consultation and data subject requests. It also checks for processing only on documented instructions (legal requirements excepted), confidentiality commitments from authorized personnel, and a description of appropriate technical and organizational security measures under GDPR Article 32.

*Which other laws does the skill say to watch?*
Beyond GDPR and CCPA/CPRA, it lists LGPD (Brazil), POPIA (South Africa), PIPEDA (Canada, federal), PDPA (Singapore), the Privacy Act (Australia), PIPL (China) and UK GDPR.

*Is breach reporting mentioned for Singapore or Canada?*
For Singapore it is: the skill describes PDPA as having mandatory breach notification, a Do Not Call registry and PDPC enforcement. For Canada's PIPEDA, the differentiators it gives are a consent-based framework, OPC oversight and ongoing modernization.

*Can these answers be relied on as legal advice?*
No. The skill says that it does not provide legal advice, that requirements change frequently, and that they should be verified with authoritative sources.